Twenty minutes into searching an Okta app's settings, the developer of a florist's gift-message writer still has not found where to enter the audience. He is connecting the service to the Claude API through Workload Identity Federation, which trades an Okta JWT for a short-lived Anthropic access token.

He is looking at the wrong object. The Okta setup is split across two:

- The service app integration (type **API Services**, OIDC, machine-to-machine) holds the generated Client ID and the client authentication method, such as `private_key_jwt` or a client secret.
- The custom authorization server holds the audience (`https://api.anthropic.com`), the scope, the access policy and any custom claims.

For the second object, he can configure Okta's default authorization server or create a new custom one. Exact navigation varies with the Okta org configuration and the admin console version.